**Manual-install MCP tunnel, four hosts. What happens in the gap after I hit Rotate token in the Console?**

The gap is a real risk window. On MCP tunnels for Claude Platform (research preview) deployed with Docker Compose and no programmatic access, clicking **Rotate token** on the tunnel detail page in the Claude Console invalidates the current token immediately. Until a host has the new `TUNNEL_TOKEN` and a restarted cloudflared container, a cloudflared restart there, from a crash or a host reboot, leaves it unable to reconnect. Go through all four hosts promptly after the click, running this from `mcp-tunnel/` with the new token:

```bash
export TUNNEL_TOKEN='eyJ...'
docker compose up -d cloudflared
```